# A tour of session, MCP and style management in the Claude Code VS Code extension

The Claude Code extension for VS Code gained several housekeeping tools in early September 2026.

The session list came first. Release 2.1.261 (September 4, 2026) put "Archive session" in the list's right-click menu, so a finished conversation could be archived by hand. Four days later, 2.1.265 (September 8, 2026) automated the job: sessions that stay inactive for a set period are archived, and the new "Archive inactive sessions" setting controls the behavior, with a default of 14 days. A session that has dropped out of view after two idle weeks may therefore have been archived.

MCP servers, which connect Claude Code to outside tools through the Model Context Protocol, became manageable inside the editor in 2.1.261. The MCP servers dialog received an Add server form and a Remove action, so neither task required leaving the IDE. A related improvement to Claude Code in 2.1.265 concerned remote MCP servers that need sign-in: Claude Code stopped registering an OAuth client with such a server until the user actually authenticates.

The Output styles menu was the third area. In 2.1.261 it gained a walkthrough named "Build a custom style". Completing it writes a custom output style file, and the new style is listed in the menu right away.